`pending_configuration` is the `status.type` of a freshly registered External Storage, Anthropic's record of a bucket for Enterprise Frontier Safeguards (beta) customer-owned storage. The Admin API response for a Google Cloud bucket also has a null `setup_template_version` and an `id` that later setup steps use:

```json
{
  "type": "external_storage",
  "id": "estrg_01SDCCSbTxrXDpWc1phhtcfK",
  "display_name": "Claude retention",
  "user_profile_id": null,
  "provider_config": {
    "type": "gcp",
    "project_number": "123456789012",
    "bucket_name": "acme-claude-retention",
    "region": "us-east5"
  },
  "status": {
    "type": "pending_configuration"
  },
  "setup_template_version": null,
  "created_at": "2026-10-08T17:00:00Z",
  "updated_at": "2026-10-08T17:00:00Z"
}
```